**Q: I've been buying ads for years, and letting a chat tool near live budgets makes me cautious. My understanding is that Adspirer has you confirm before any real money goes out. Correct?**

Correct, according to Adspirer's listing in the Claude marketplace. The Adspirer Ads Agent plugin comes with a built-in best practices skill that guides campaign creation. That skill supplies platform-specific workflows, budget minimums and safety confirmations. The listing describes the result as "ensuring you always confirm before spending real money." The skill is part of the plugin that manages campaigns on Google Ads, Meta Ads, TikTok Ads and LinkedIn Ads through natural language.